**What should my MCP connect page compare to confirm it's the right user?**

*I've got `/connect` sitting in front of the third-party OAuth step. Is "user is logged in" a sufficient check?*

Being logged in is only part of it. In Model Context Protocol (MCP) URL mode elicitation, a "connect URL" such as `https://mcp.example.com/connect?...` is a page on a web-accessible server that checks the visitor before redirecting to third-party authorization. The non-normative example in the 2026-07-28 specification makes two checks: the user has a valid session cookie, and that cookie belongs to the same user who was using the MCP client to generate the elicitation.

One way to make the second check is to compare the authoritative subject, the `sub` claim from your MCP server's authorization server, with the subject from the session cookie. Redirect only when they match.